Before gating merges on a score, Ingrid wants to know which of her ticketing plugin's checks count toward it.

In a two-arm run of Claude Code's `claude plugin eval` (v2.1.269 or later), where each case runs with and without the plugin, the graders left out of the score include:

* Every `tool_used` grader whose `tool` is `Skill`
* Every `regex` grader with `target: mock_calls` and every `llm` grader with `focus: mock_calls`, when each mocked MCP server in the case is one the plugin declares
* Any grader marked `arm: with-only`

These appear only as pass/fail indicators for the runs with the plugin. One of Ingrid's cases has a single grader, a `tool_used` check on `Skill`. That grader is scored normally, because when every grader in a case is in the excluded set, nothing would be left to score.